Reviewing how a Pinterest Ads budget is pacing, and getting proposed budget scenarios that are capped, can be done without any change to spend. The Claude marketplace plugin Pinterest Ads Optimizer - Automations.app lists a skill for this among its read-only Pinterest Ads skills. The scenarios are proposals only, and the skill that produces them is `pinterest-ads-budget-pacing`.